**Why Claude Code in WSL2 may fail to see a JetBrains IDE on Windows**

A JetBrains IDE such as IntelliJ IDEA or PyCharm can be open on Windows while Claude Code, started in a WSL2 shell, still cannot reach it. Traffic from WSL2 to the Windows host can be stopped by Windows Firewall or by the NAT networking that WSL2 uses, and these two are the usual culprits. Claude Code reports the failure as "No available IDEs detected". People on WSL1 avoid this particular problem, since WSL1 works directly on the host's network.